**Q: Our self-hosted runner for Claude Code started rejecting sessions. We symlink the repository path to another disk. Related?**

Very likely. Claude Code 2.1.325 (November 13, 2026) changed self-hosted runners to refuse a session when its session folder or its repository path is a symbolic link. Your symlinked repository path matches the second case. There was one exception: a checkout produced by a `checkout` hook is not refused on these grounds. Outside that exception, check both locations, the session folder and the repository path, since a symbolic link at either one is enough for the runner to turn the session away.